**`fanout.sh` in the Archil EDGAR demo**

`fanout.sh` starts the analysts in the Archil EDGAR demo (anthropics/claude-quickstarts). It creates one session per argument, each a company or a person, on the agent and environment recorded in `claude-lock.json`:

```sh
./fanout.sh "Tesla" "Venture Global (NYSE: VG)" "Sanjit Biswas, CEO of Samsara"
```

Meanwhile `start.sh` streams the log of every sandbox. When an analyst finishes, the last message in its session is a five-line summary. The full report is written to `reports/<session>/report.md` on the Archil disk, and any machine that mounts the disk can read it.